**Q: I tried to restrict a plugin to a group in Claude Enterprise and the picker says "No groups in this organization." Do I have to set up SCIM first?**

SCIM is one of two options. The picker for a plugin's group availability uses the user groups listed at **Organization settings > Groups**, and the message **No groups in this organization.** means your organization has none yet. Groups get there either by syncing from your identity provider through SCIM or by someone adding one on that page with **Add group**. Once a group exists, go back to the plugin's menu on the **Inventory** tab or **Plugins** page, select **Group access…**, and choose the group and its availability. Group availability for plugins is an Enterprise feature.